At month end, the co-owner of a design studio wants four answers: who owes the studio and for how long, what the studio owes, how cash looks ahead, and what can be handed to the accountant.

BillingMart's MCP server, listed as a plugin in the Claude marketplace, includes reporting tools named for these questions. `ar_ageing_report` refers to accounts receivable, the money owed to the studio, and `ap_ageing_report` refers to accounts payable, the money it owes. The list also has `cash_forecast`, `collections_insights` and `accounting_export`. The listing names access to accounts receivable, accounts payable and financial reports among the server's key features. The co-owner can ask Claude in plain language, and the tools work within her existing access rights in BillingMart.